Short on time, a newly hired AI governance counsel plans to rush through the setup questions so that she can start sorting requests from sales and marketing the same afternoon.

The README of the `ai-governance-legal` plugin, in Anthropic's claude-for-legal repository, warns against that: "Use case triage is only as good as the registry." Triage classifies each proposed use as approved, conditional or never by checking it against the team's use case registry, so a thin registry weakens every result. The README's advice is to spend the setup interview getting the red lines right, because "they drive everything."

She starts with the interview and gives the red-line questions real attention, then triages:

```
/ai-governance-legal:cold-start-interview
/ai-governance-legal:use-case-triage "Sales team wants to use AI to score leads automatically"
```